To audit which of an agent's tool calls were denied or paused by the server in Claude Managed Agents (beta), go through the session's `agent.tool_use`, `agent.mcp_tool_use`, and `agent.custom_tool_use` events. If the session is multiagent, include the events of every thread too. The field to inspect on each event is `evaluated_permission`, which the C# and Go SDKs call `EvaluatedPermission` and the Java and PHP SDKs call `evaluatedPermission`.